A robotics company runs Claude's sandbox on its own infrastructure. An infrastructure engineer added a rule refusing requests to a file-sharing host, yet Claude's `curl` commands in Slack still reach it. The rule looks correct and is attached to the right channel.

One thing to check is the path that the traffic takes. The rule is a domain entry, managed through the Claude Tag API, which is in beta and open to Claude Enterprise organizations only. Domain entries allow or block Claude's requests to named hosts, and they depend on Agent Proxy, Claude Tag's network layer. Agent Proxy is where a matching allow entry lets a request through and a block entry refuses it.

A self-hosted environment, where the environment is the sandbox that Claude works in, might bypass Agent Proxy. The engineer should confirm that requests pass through it before relying on the entry.